Beta status applies to Anthropic's Rust SDK for the Claude API, the official `anthropic` crate that starts at version 0.1.0. In practice the label means that the interface can change in a minor release. The step from 0.1 to 0.2 is an example of such a release, so types and methods that a program uses under 0.1 may look different afterwards.